Create Workspace, the Claude API's beta endpoint `POST /v1/organizations/workspaces`, creates a Workspace from a JSON body. This curl request authenticates with a bearer token and sends a name, a Console display color, a customer-managed encryption key ID, tags and a user profile ID. `external_key_id` requires CMEK to be enabled for the organization and is write-once: an attached key cannot be detached or replaced.

```bash
curl https://api.anthropic.com/v1/organizations/workspaces \
    -H 'Content-Type: application/json' \
    -H 'anthropic-version: 2026-10-21' \
    -H "Authorization: Bearer $ANTHROPIC_API_KEY" \
    -d '{
          "name": "Workspace Name",
          "display_color": "#6C5BB9",
          "external_key_id": "ekey_01SDCCSbTxrXDpWc1phhtcfK",
          "tags": {
            "env": "prod",
            "team": "platform"
          },
          "user_profile_id": "uprof_01SDCCSbTxrXDpWc1phhtcfK"
        }'
```